`api_key()` is the `ClientBuilder` method that passes a Claude API key in code when using the Anthropic Rust SDK (beta). The builder starts from `from_env()`, receives the key as a string, and yields the client at `build()`:

```rust
let client = ClientBuilder::from_env()
    .api_key("my-anthropic-api-key")
    .build()?;
```

Other settings are available on the same builder. `.base_url(...)` takes the address to send requests to, such as a gateway, and `.credentials(...)` takes an async function that fetches an access token.